Copying straight from the browser's address bar, a developer of a wine-pairing assistant fills the agent's list of permitted vineyard sites with `https://example.com`, adds `example.com:443` for one shop, and tries `*.example.com` to catch everything else. Saving the agent fails with a 400 `invalid_request_error`.

Claude Managed Agents expects plain hostnames in the `allowed_domains` and `blocked_domains` lists of `web_search` and `web_fetch`. A scheme, a port or a wildcard makes an entry invalid. All three attempts reduce to the same thing, and a listed domain already covers its subdomains:

```json
{
  "type": "web_fetch",
  "name": "web_fetch",
  "enabled": true,
  "allowed_domains": ["example.com"]
}
```

This object goes in the `configs` array of `agent_toolset_20260401`. Two kinds of untidiness are tolerated. Matching is case-insensitive, so `Example.com` works, and a single trailing `/`, as in `example.com/`, is ignored.